`/v1/agents`, `/v1/sessions` and `/v1/environments` are Claude Managed Agents endpoints, and the Anthropic SDKs support them and related resources in beta. Each SDK's repository under `github.com/anthropics/` holds the bindings for its language, meaning the classes, methods, namespaces and fields. Within a repository, the Managed Agents bindings appear under names such as `BetaManagedAgents`, `beta.agents` and `beta.sessions`, or under the equivalent namespace for that language.